**Q: I came across something called Highspot in the Claude marketplace. What is it, and what does it let me do?**

Highspot by Seismic is a plugin listed in the Claude marketplace at claude.com/marketplace/plugins/highspot. Its tagline reads "Search, share content, and take action to win deals." The listing's longer description names four things a user can do with it: search for content, get answers, see analytics, and take action with personalized guidance from Highspot by Seismic. Sharing content appears in the tagline, while analytics and personalized guidance appear in the description beneath it. The listing page carries an "Add to Claude" button, which opens in a new tab.